Developers who want Claude to use their own folders of instructions, scripts, and templates, known as skills, do not have to host anything, since those skills execute inside Claude's code execution sandbox. What developers do need is a way to upload skills, keep versions of them, and attach them to any request. The Claude Platform provides this through the Skills API, which Anthropic says became simpler for uploading and versioning when it reached general availability.